**Telling direct tool calls from programmatic ones**

With programmatic tool calling on the Claude API (code execution version `code_execution_20260120` or later), a tool request can come straight from Claude or from a script that Claude runs in the code execution container. A client that wants to log the two separately can read the origin from the block itself, since each `tool_use` block includes `caller`. Traditional calls show `{"type": "direct"}`, while calls from code look like this one:

```json
{
  "type": "tool_use",
  "id": "toolu_xyz789",
  "name": "query_database",
  "input": { "sql": "<sql>" },
  "caller": {
    "type": "code_execution_20260120",
    "tool_id": "srvtoolu_abc123"
  }
}
```